A depth of 28,000 levels is the most that Claude Code 2.1.299 accepts in a value handed back by certain extension code. Anything nested more deeply is refused with an error that states the limit. The rule covers two kinds of code: plugin hooks, and workflow scripts, whose earlier allowance had been 100,000 levels.